The data-context-extractor skill in Anthropic's Data Analyst plugin (anthropics/knowledge-work-plugins) includes sample schema exploration queries in two SQL dialects. The BigQuery pair lists datasets and the tables in a dataset, and the Snowflake pair lists schemas and tables.

```sql
-- BigQuery: List datasets
SELECT schema_name FROM INFORMATION_SCHEMA.SCHEMATA

-- BigQuery: List tables in a dataset
SELECT table_name FROM `project.dataset.INFORMATION_SCHEMA.TABLES`

-- Snowflake: List schemas
SHOW SCHEMAS IN DATABASE my_database

-- Snowflake: List tables
SHOW TABLES IN SCHEMA my_schema
```

They appear in the discovery phase of Bootstrap Mode, where Claude explores the warehouse before generating a new skill.